**Q: New to this. Our brand has its own typeface. How do I get it into the burned-in captions from the QuickDesign CLI?**

Unless the typeface is on Google Fonts, the `--font` flag of `quickdesign video subtitle` can't use it. Captions are rendered through a fal endpoint, and fal pulls fonts only from fonts.google.com, so the flag should be given a Google Font name such as Montserrat, Inter, Poppins or Bebas Neue. When a user asks for a custom font, the QuickDesign skill (anthropics/claude-plugins-community) tells Claude to fall back to a similar Google Font. For example:

```bash
quickdesign video subtitle ./final.mp4 \
  --style tiktok \
  --font Poppins \
  -o ./final-custom.mp4 --wait
```